Marcus teaches a coding bootcamp and projects VS Code onto a screen. Claude's stream of tool activity buries the answers his students need to read, and he wants to reach the latest reply or a pending approval without touching the mouse.

Two commands in the Claude Code VS Code extension help. **Toggle Focus View** hides or shows tool activity in the conversation. Its shortcut is `Ctrl+Option+F` on Mac and `Ctrl+Alt+F` on Windows and Linux, and the shortcut requires a visible chat panel. The command needs extension v2.1.221 or later.

**Focus Last Message**, available from v2.1.268, moves keyboard focus to the chat panel's newest message or to a waiting permission prompt. It has no shortcut listed; most extension commands run by name from the Command Palette after typing "Claude Code".